**Q: My team keeps editing the same Claude prompts. Do XML tags help us humans at all, or only the model?**

They help you as well. Structuring a prompt with XML tags makes it more maintainable and easier to debug, on top of helping Claude parse it. XML tags are named markers that wrap each distinct portion of the prompt, and you can choose custom names that describe the contents. A sales analysis prompt might hold its data in `<sales_records>`, while a meal plan template keeps its inserted values in `<athlete_information>`. With labels like these, the prompt shows plainly where each block begins and ends and what it represents.